**Q: When Anthropic's ip-legal setup interview asks "who decides" after a bad finding, decides what exactly? I'd like to brief my team before we sit down with it.**

The `cold-start-interview` skill in the ip-legal plugin (claude-for-legal repository) names specific choices. For a trademark clearance conflict, the decision is whether to file, change the mark, or clear it with a consent agreement. Where a GPL-family copyleft dependency turns up in a product you distribute, the decision is whether to remove it, open-source the product, or re-architect. The freedom-to-operate (FTO) blocker question, which concerns a patent the product plausibly reads on, is framed around people instead: the skill asks whether engineering, product or the general counsel (GC) decides.